**Q: During setup, the employment-legal plugin asked whether I'm a lawyer. I assumed that was just a survey question and wouldn't show up in the documents. Is that so?**

That's mistaken, because the answer appears on the documents themselves. In the employment-legal plugin from Anthropic's claude-for-legal repository, the cold-start interview's "Who's using this?" question determines the work-product header, the label placed on what the plugin drafts. It applies to every termination memo, handbook draft and investigation summary.

There are two versions. Outputs for a lawyer or legal professional carry the privilege header. Outputs for a non-lawyer, with or without regular access to an attorney, carry the "research notes, review with counsel" header.